**Q: Does Anthropic hold on to our Agent Proxy keys or saved credentials? What about keys we've revoked?**

For a self-hosted Agent Proxy, Anthropic keeps each Agent Proxy key's label, creator, and dates until your organization is deleted, but it doesn't keep the key itself. Revoking leaves a trace: Anthropic keeps a record of each revoked key or token with no set expiry.

Details of saved credentials, such as their allowed hosts, type, creator, and last use, are copied to Anthropic's analytics systems. The secret isn't copied. All of this applies to both claude.ai/code sessions and Claude Tag sessions, where Claude works in Slack.